**Q: I have a fallback model configured in Claude Code, yet a rate-limit error showed up right away with no retry. Shouldn't the fallback have caught it?**

Rate-limit errors are one of the exceptions. Claude Code 2.1.166 (June 6, 2026) began retrying a turn on the fallback model, the backup configured with the `fallbackModel` setting or the `--fallback-model` flag, when the API rejects a request with an unexpected non-retryable error. That retry happens once.

Four kinds of errors skip it and still surface immediately: auth errors, rate-limit errors, request-size errors and transport errors. What you saw matches the intended behavior, and you would see the same with a bad credential or an oversized request.